Two symptoms share one cause. A colleague reports a page headed **Your current network can't access this organization**, and a service logs a 403 `permission_error` from the Claude Messages API with the text `Your IP address isn't in this organization's allowed range.` In each case the connection came from an address the organization hasn't permitted. The page is the form shown to people, the rejection is the form given to API requests on covered endpoints, and both come from the beta IP allowlist.